`ANTHROPIC_FOUNDRY_RESOURCE` names a Microsoft Foundry resource for the `ant` CLI, but setting it alone does not make `ant` use Claude in Microsoft Foundry. The reason is that a Claude Code setup can export this variable with no key or token beside it. Foundry is selected by any one of three things: a Foundry API key, a Foundry access token, or the `--foundry-resource` flag.